`New`, `Get` and `ResultsStreaming` on `client.Messages.Batches` make up the Go SDK workflow for Claude's Message Batches API. `New` submits the requests, `Get` is called repeatedly until processing has ended, and `ResultsStreaming` then delivers the results.

```go
batch, err := client.Messages.Batches.New(ctx, anthropic.MessageBatchNewParams{Requests: requests})

// repeat until batch.ProcessingStatus == anthropic.MessageBatchProcessingStatusEnded
batch, err = client.Messages.Batches.Get(ctx, batch.ID, anthropic.MessageBatchGetParams{})

stream := client.Messages.Batches.ResultsStreaming(ctx, batch.ID, anthropic.MessageBatchResultsParams{})
```

Error checks are omitted above, and `requests` is a `[]anthropic.MessageBatchNewParamsRequest`.